Web Search lets Claude look online for options such as recipes and reviews. In the Claude app it should be turned on in the chat bar before a user asks for that kind of research, for example finding a dessert that travels well to a potluck. The new Claude experience differs: it has no web search toggle, and Claude searches the web when doing so helps.